**Q: Is data gone for good if `/workspace` comes up empty after a downgrade? We run self-hosted Claude Managed Agents with Docker Compose, went back to a 0.16 release, and agents in older sessions can't find anything they'd saved.**

The files are most likely still there. Releases 0.16.x and earlier don't mount session volumes, which are the Docker volumes that hold a session's `/workspace` files. The sandbox therefore starts without the earlier files, but the volumes themselves stay on disk, and you get the files back by copying them out of those volumes.

This kind of recovery works only on Docker Compose. Also mind the timing: if any of those sessions were archived, deleted, or lost in a database restore, copy their volumes before you upgrade again, because the upgrade deletes them.